Every month a consultant copies last month's overdue notice to one particular client, changes the invoice number and amount, and hopes he has not missed a field.

The email-agent demo in Anthropic's claude-agent-sdk-demos repository includes an example action template for this chore, `send-payment-reminder-to-acme.ts`, with the id `send_payment_reminder_acme`. An action template is a TypeScript file that exports a `config` and a `handler`, and the chat agent fills in its parameters. This one sends a payment reminder for overdue invoices to the hard-coded address accounts.payable@acmecorp.com. Its `parameterSchema` defines `invoiceNumber`, `amount` and `dueDate` as strings and `daysPastDue` as a number, and all four are mandatory:

```typescript
required: ["invoiceNumber", "amount", "dueDate", "daysPastDue"]
```

The recipient is not a parameter, so the consultant's version would need his own client's address written into the handler.